Positive feedback on AI-driven edit requests rose from roughly 70% to 90% at one no-code platform, and user satisfaction with those requests went up by about 30%. Improved latency contributed, as did better quality in component and UI generation, according to the customer case study. The change followed Bubble's switch from its previous model provider to Claude.